A customer sends a drawing for something the shop has never made, and the engineer handling it finds no earlier job to check against. For a genuinely new part with no comparable, the quote-build skill of the Claude for Manufacturing plugin tells Claude to say so clearly and not produce a confident number off nothing. It turns to the hours ladder, the ranked list of bases for hours kept in `hours-ladder.md`. Rung 3, hours from the confirmed geometry estimate, applies where such an estimate exists. Rung 4, first principles, applies only where there is nothing better. On either rung, each operation is labelled with its rung and names what would firm it up, and the split between setup hours and run hours is kept.